A fitness-coaching startup has set up Claude Platform on AWS and holds a workspace ID. Its Ruby developer searches for a separate gem to install, finds the Bedrock classes instead, and isn't sure where the ID goes.

The Anthropic Ruby SDK covers Claude Platform on AWS with `Anthropic::AWSClient`, which is available in beta. The class is part of the main `anthropic` gem, and it requires the `aws-sdk-core` gem as well:

```bash
bundle add anthropic
bundle add aws-sdk-core
```

There are two ways to supply the workspace ID. The developer can pass `workspace_id:` to the constructor:

```ruby
anthropic = Anthropic::AWSClient.new(workspace_id: "your-workspace-id")
```

Alternatively, the deployment can set the `ANTHROPIC_AWS_WORKSPACE_ID` environment variable, which keeps the ID out of the coaching app's code.